Reviewing a pull request at an insurance brokerage, Yuki notices that a colleague passes the parent's ID first in every call that manages their Claude setup. His reasoning is that the parent comes first in the URL.

That rule fails for some calls. In the beta Claude Tag namespaces `bundles.domains` and `bundles.targets` of the Anthropic TypeScript SDK, where a bundle is the parent resource, only `create` and `list` take `bundleID` as the first positional argument. The single-item methods, `retrieve`, `delete` and (for domains) `update`, take `domainID` or `targetID` first, even though their URL path also contains {bundle_id}.

```ts
const bundles = client.beta.organization.claudeTag.bundles;

await bundles.domains.create(bundleID, { ...params });
await bundles.targets.list(bundleID, { ...params });

await bundles.domains.update(domainID, { ...params });
await bundles.targets.retrieve(targetID, { ...params });
await bundles.targets.delete(targetID, { ...params });
```

`client` is the SDK client and `params` stands for each call's request parameters. Yuki asks him to fix the single-item calls.